**CallMeMCP Phone: a Claude marketplace plugin for reaching the user by phone**

CallMeMCP Phone is a plugin listed in the Claude marketplace. According to its listing, it lets an agent call or text the user's phone and receive the user's spoken answer back as text. The listing names both iPhone and Android phones. The exchange runs in two directions: the agent reaches out with a call or a text, and what the person says in reply comes back to the agent in written form.

The plugin holds no code of its own. Its listing says "Hosted MCP at callmemcp.com, no code in this plugin," which means that the MCP service the plugin relies on is hosted at that domain. There is also a requirement outside the plugin: it needs the /call-me app, which comes from callmemcp.com.

Serdar Oztetik is named as the maker of CallMeMCP Phone. The listing shows a developer tier for the plugin, and that tier is Verified. In the Claude marketplace, Verified plugins come from developers whose identity Anthropic has verified. As defined there, the label concerns who the developer is.

Three names are attached to the plugin in different roles. Serdar Oztetik makes it, callmemcp.com hosts the MCP and supplies the /call-me app, and Anthropic verified the developer's identity.